**The "Model not found" error in Claude Code**

```text
Model 'claude-opus-9' not found
```

Claude Code shows this message when you switch to a model by name and it can't confirm that a model with that name exists. Names that are a model alias, or another spelling Claude Code accepts locally, aren't the ones sent for checking. Any other name is verified with a minimal API request, and the error is usually your API endpoint's answer to that request.